**Profile updated, request still refused**

A refusal a few minutes after editing a user profile doesn't necessarily mean that the edit failed. In Claude Platform OAuth linked billing (beta), setting `"access_type": "passthrough"` on a profile can take about 10 minutes to take effect. The edit matters for organizations that Anthropic has limited to billing customers, which can't pay for Claude API requests themselves. For them, a profile whose `access_type` is anything but `passthrough` is one cause of HTTP `403` with the code `linked_billing_required`.